The most important design lesson in the riv2025-long-horizon-coding-agent-demo codebase, by its onboarding guide's account, is "incentives over instructions". In this archived Anthropic project, completing a phase serves as the agent's incentive, so the design does not rest on instructions alone. The order set by the system prompt begins with CDK code and stubs (Phase 2a), pauses for CI/CD, continues with full handlers (Phase 2b) and reaches the frontend in Phase 3. The guide's name for this structure is phase-driven prompts.